**I'd love for Claude Code to run my npm scripts and make commits without pinging me every time, but I want to be the one who pushes. Can a config guarantee it never pushes?**

This configuration gets you most of the way, though it isn't a guarantee:

```json
{
  "permissions": {
    "allow": [
      "Bash(npm run *)",
      "Bash(git commit *)"
    ],
    "deny": [
      "Bash(git push *)"
    ]
  }
}
```

With these settings, Claude Code runs npm scripts and git commits without asking, and it refuses commands that begin with `git push`. The gap is in that word "begin". The deny rule matches the command's text, so a push spelled differently, such as `git -C . push`, isn't matched by `Bash(git push *)`.